The model needs to see what a tool produced, even when the tool ran on your machine. In Claude Managed Agents, this means that when a bash command executes in a container you host, both the command and its output pass to Anthropic's control plane. The behavior applies to environments of type `self_hosted`: execution takes place on your infrastructure, while tool inputs and outputs still travel to Anthropic.